**Q: I've always read `id` from delete responses and `data.id` from webhook events in the Go SDK. Is that still the right way?**

Those fields are now deprecated in many places in favor of names that state the resource. Version 2.22.0 of the Anthropic Go SDK (2026-12-14) added fields such as `skill_id`, `message_batch_id` and `telemetry_destination_id` to delete responses and deprecated their `id`. For webhooks, it added named resource IDs such as `session_id` to the event data and deprecated `data.id`.

The change spread in later releases. Version 2.25.0 (2026-12-18) applied it to Claude Tag delete responses, and 2.26.0 (2026-12-21) to more delete responses. Switch to the resource-named fields. For telemetry destinations, 2.24.0 (2026-12-16) reported that the delete response has `telemetry_destination_id` instead of `id`.